The prototype of a language-practice mobile app calls Claude straight from the phone. The credential is bundled into the app, and a copy sits in a config file committed to the team's repository.

Both locations are wrong for a Developer API key, the secret from the Claude Console that accompanies each Claude API request. There are three places where a key should never be: source control, client-side code and prompts. The app bundle is client-side code and the repository is source control, so the key has to come out of both.

The place to store it is a secrets manager, and the team should rotate the key on a schedule. Since this key may already have been exposed, they should also disable or delete it on the API keys page of the Claude Console (`platform.claude.com/keys/api-keys`).